**Can't find `EnvironmentWorker` in the C# SDK. Wrong namespace?**

You aren't missing an import, because the C# SDK doesn't have it. `EnvironmentWorker`, the class that serves wrapped MCP tools from a self-hosted sandbox in Claude Managed Agents (beta), is included only in the Python, TypeScript and Go SDKs.

In any of those three, convert the MCP server's tools with the SDK's helper and register them next to the built-in toolset, not in place of it:

- Python: `beta_agent_toolset_20260401()`
- TypeScript: `betaAgentToolset20260401()`
- Go: `agenttoolset.BetaAgentToolset20260401()`

In Python, where `mcp_tools` is the list of converted tools, the worker's `tools` factory combines both:

```python
tools=lambda env: [*beta_agent_toolset_20260401(env), *mcp_tools]
```

The `ant` CLI worker isn't a substitute, because it has no way to register a custom tool implementation.